A support lead at a travel agency notices that a plugin her team uses seems different this week, and she asks the company's Claude administrator whether anyone changed it. The administrator has been asking colleagues one by one.

Claude's Compliance API keeps an activity feed for the organization, and a plugin update is recorded there under the type `claude_plugin_updated`. The administrator can request only those events:

```
GET /v1/compliance/activities?activity_types[]=claude_plugin_updated
```

Each result can carry `plugin_id` and `plugin_name`, which point to the plugin concerned, while `actor` shows who acted. Both plugin fields are optional and nullable, so a script that looks for the support team's plugin by name has to cope with entries where the name or the ID is missing or null.